An MCP server that needs a language model to generate something, yet has no API key for a model provider, can ask the connected client to run the generation for it. The client decides whether a model is accessed, which one is chosen and what permissions apply. In the Model Context Protocol this arrangement is named Sampling, and the results are described as "completions" or "generations". Protocol version `2026-07-28` marks the feature as deprecated, and existing implementations should move to LLM provider APIs directly.